**`content` and `structured_content` in MCP tool results**

In the Model Context Protocol (MCP) Python weather server tutorial (docs version 2026-07-28, Python MCP SDK 2.4.0 or higher), `content` and `structured_content` are the two parts of every tool result. The `content` field carries text for the language model to read. The `structured_content` field carries the same data as JSON that matches the tool's output schema, which describes the shape of data clients should expect, so applications can use it directly. Both `get_alerts` and `get_forecast` fill in both fields.

```python
return CallToolResult(
    content=[TextContent(type="text", text=text)],
    structured_content=alerts.model_dump(mode="json"),
)
```